**Q: Can Claude actually send my Python file tool something like `/etc/hosts` or `../../notes.txt`? My `input_schema` declares `path` as a required string, so I assumed anything weird gets filtered out.**

Both values are valid strings, so the schema lets them through. A path in a Claude API tool input, whether from `claude-opus-5-6` or another model, is untrusted model output, and schema validation checks its shape, not where it points. Three kinds of path can leave your project root: those using `..`, absolute paths, and symlinks that lead elsewhere. Resolve the path and reject any escape before the write happens:

```python
from pathlib import Path

ROOT = Path.cwd().resolve()
args = block.input  # block: a tool_use block from the response
target = (ROOT / args["path"]).resolve()
allowed = target.is_relative_to(ROOT)  # write only when True
```